**`BetaLocalFilePolicy` and `BetaNodeFilePolicy` with remote browsers**

`BetaLocalFilePolicy` in Python and `BetaNodeFilePolicy` in TypeScript are the path checks shipped with the beta browser toolset in the Claude SDKs. They check paths on the filesystem of the process that runs the SDK. A remote browser, one that shares no filesystem with that process, reads and writes its own filesystem instead. The shipped checks therefore do not protect it.